Every month, Devon, a nonprofit program coordinator, asks Claude to draft a board update. Each time he pastes in the same survey results and historical figures, then repeats that the language must be formal and the sources cited. Last week he also asked Claude a quick question about a spreadsheet formula, and he wonders whether both kinds of task need the same setup.

They don't. A project in Claude, a workspace with its own knowledge base and instructions, is most valuable for ongoing work rather than a one-off question. Three signs point to creating one: reference materials used repeatedly (meeting notes, survey results, reports, historical data), consistent requirements for Claude's responses (formal language, cited sources, a fixed template), or several people who should work from the same foundation. The board update shows the first two signs, so it deserves a project. The formula question does not.